**Checking an environment's work items from a terminal**

With an environment ID and the environment key in hand, one shell command shows an environment's work items on the Claude API. Here `$ENVIRONMENT_KEY` is a shell variable you set to the environment key; a Claude API key placed there is rejected.

```bash
curl https://api.anthropic.com/v1/environments/$ENVIRONMENT_ID/work \
    -H 'anthropic-version: 2026-10-21' \
    -H 'anthropic-beta: managed-agents-2026-04-01' \
    -H "Authorization: Bearer $ENVIRONMENT_KEY"
```

The command calls the beta List Work Items endpoint, `GET /v1/environments/{environment_id}/work`.